Once a slow custom tool call has had its immediate answer, an application using async tools on the Messages API (Claude Opus 4.8 and newer models) can send more under the same `tool_use_id`. It can report how far the job has come and leave the call open by setting `status: "running"`, which is a progress update. It can also deliver the outcome without that status, which is the final result. Both kinds arrive after the call's first result, so both are named late results.

```json
{ "type": "tool_result", "tool_use_id": "toolu_03", "content": "Step 2 of 5 complete.", "status": "running" }
```

```json
{ "type": "tool_result", "tool_use_id": "toolu_03", "content": "All 5 steps complete." }
```